The `zoom-meeting-sdk-react-native` skill, in the partner-built Zoom plugin in Anthropic's anthropics/knowledge-work-plugins repository, gives one rule about credentials among its critical notes: "Keep JWT generation on backend, never embed SDK secret in app." A JWT (JSON Web Token) is part of the pattern for joining a meeting with the Zoom Meeting SDK for React Native. Under the rule, the backend generates that token and the SDK secret stays out of the mobile app.